A restaurant reservation bot running on the Claude API receives party sizes as text when its backend expects a number. Now and then a call also includes a "seating preference" field that the developer never defined. She has been patching both problems with cleanup code.

Claude API tool use has a direct fix for each symptom. Wrong parameter types likely come from an ambiguous schema. She can add `strict: true` to the tool, which turns on strict mode, provided the schema stays within the supported JSON Schema subset. Adding `input_examples` is the alternative for type problems.

An invented parameter has a different likely cause: the model over-generating when strict mode is off. The remedy there is `strict: true`, under the same condition that the schema belongs to the supported subset. If her schema qualifies, that one setting addresses both symptoms.